`dotnet add package Anthropic.Foundry` installs the C# SDK package for Claude in Microsoft Foundry in a single step. The PHP counterpart is a Composer command naming two packages, the Anthropic SDK and Guzzle 7, so both arrive together.

```bash
# C#
dotnet add package Anthropic.Foundry

# PHP
composer require "anthropic-ai/sdk" "guzzlehttp/guzzle:^7"
```

Only the C# package carries Foundry in its name.